Conformance tests for the Model Context Protocol (MCP) have one canonical home, the MCP conformance repository, and that repository has a formal place in the lifecycle that SEPs (MCP's numbered proposals) follow toward `Final`. This arrangement was set by SEP-2484, a Process SEP created on 2026-03-27 and now Final. Anyone reading SEP-1627 (Conformance Testing) should treat it as replaced, since SEP-2484 supersedes it. SEP-2484 is itself preserved as a historical record of the design as accepted, so the current MCP specification and its changelog hold the authoritative requirements.